Two backends power a sports-league scheduling app. One calls the Claude API directly to draft fixture announcements. The other answers fan questions through Claude Models on Google Cloud (Anthropic managed). The team hopes a single keyless setup in the Claude Console can cover both.

It covers only the first. Workload Identity Federation, where an identity provider's signed JWT is exchanged for a short-lived Anthropic access token, is set up for workloads that call the Claude API directly. A workload that reaches Claude through a cloud platform's own endpoint authenticates with that platform's credentials instead.

So the announcement backend can go through federation setup, with an issuer, a service account, and a federation rule. The fan-question backend uses Google Cloud credentials. The deciding question for each service is which endpoint it calls.